**I'm new to Managed Agents. My agent finished its work, and I'd like to see every file that belongs to that one session. How is that done in Java?**

Use the beta files listing in the Anthropic Java SDK and scope it to the session. `FileListParams`, from `com.anthropic.models.beta.files`, takes the session ID through `scopeId`, and you add the beta flag `managed-agents-2026-04-01` with `addBeta`:

```java
import com.anthropic.models.beta.files.FileListParams;

var page = client.beta().files().list(FileListParams.builder()
    .scopeId(session.id())
    .addBeta("managed-agents-2026-04-01")
    .build());
for (var entry : page.autoPager()) {
    System.out.println(entry.id() + " " + entry.filename());
}
```

The call to `client.beta().files().list` returns a page, and iterating `page.autoPager()` walks through all the entries for that Claude Managed Agents session.